Bringing an MCP connector server's tools into a running conversation splits the work across two places. Connection details remain in the request's `mcp_servers` field, while an appended system message holds a `tool_addition` block whose `definition` is an `mcp_toolset`. The `inline-tools-2026-09-15` beta header alone is not enough for this. On the Claude API and Claude Models on Google Cloud (Anthropic managed), the request also sends the beta header `mcp-client-2026-09-15`.